**Many questions about the same long manual**

Consider a product assistant on the Claude API that includes one long manual as a citable search result in request after request. Reprocessing it each time adds cost and latency that prompt caching can reduce. To mark the manual for reuse, add `cache_control` to its `search_result` block as a sibling of `citations`. The content must still meet prompt caching's minimum cacheable lengths and its other requirements.

```json
{
  "type": "search_result",
  "source": "https://docs.company.com/manual",
  "title": "Product Manual",
  "content": [{ "type": "text", "text": "..." }],
  "cache_control": { "type": "ephemeral" },
  "citations": { "enabled": true }
}
```